**Our change process is slow. Will a new Access Transparency checkpoint key just show up one morning, or is there lead time to update our own verifier?**

For a planned key, there is lead time. Anthropic adds it to the published key fingerprints table, kept outside the API, at least 30 days before the key signs its first checkpoint for the beta transparency log. When the change is a planned rotation, the `log_keys` array from `GET /v1/compliance/transparency_log/keys` lists the new key during that period too.

Use the window to load the replacement key's fingerprint and its switch date, the day the new key starts signing, into your verifier before that date arrives. A key added beside the current one behaves differently in the API: `log_keys` lists it only after it starts signing.